"Sandbox required but unavailable" is the error that Cowork (local mode) tasks in Claude Desktop fail with on Windows computers under a particular pair of Claude Code managed settings. The combination behind it is `sandbox.enabled` plus `sandbox.failIfUnavailable`. Administrators should look for the pair in the computer's `managed-settings.json` file or Claude Code device management policy. Cowork tasks don't read those local settings if `requireCoworkFullVmSandbox` is `true` in the Claude Desktop policy.